**Someone sent me a Claude artifact, a tracker where you type things in. Is what I enter private? And is it fine to open these in general?**

Don't assume your entries are private. Some Claude artifacts save information that everyone who opens them can see, and items in a shared tracker are a typical case. Before you enter sensitive information, check whether the artifact uses shared storage, meaning saved data that's visible to the other people who open it.

As for opening them, only open shared artifacts from people you trust. Treat someone else's artifact the way you'd treat a file from an unknown sender.